**Nobody has touched this project in months, yet its chats and tasks haven't been auto-deleted. What could be holding them?**

Check for scheduled tasks and reminders. In Claude Desktop on third-party (3P) 20.10192.0 or later, where a project's chats and tasks are retained together, a scheduled task in the project that is turned on keeps them from automatic deletion. That protection doesn't apply if you set `scheduledTasksEnabled` to `false`.

A reminder is the second possibility. When the user has set one on one of the project's threads, the chats and tasks stay until the retention period has passed after the time of the reminder. From Claude Desktop 20.12914.0, a reminder that Claude set in one of the project's tasks has the same effect.